**Marketplace tier and plugin privileges in Claude Code**

The tier of a Claude Code plugin marketplace, whether official, community, or third-party, does not change what an installed plugin is able to do. A plugin from any of these catalogs can run code with your user privileges. Plugins are bundles of components such as skills, hooks, and MCP servers, and whatever they run is run as you. Review a plugin before you install it.